# Briefing: side effects of three Claude Tag Bundle changes

**Scope.** A Bundle in the beta Claude Tag API holds what Claude's sessions may use, including GitHub repository access, credentials and Bundle Domains, which are rules that allow or block requests. Three changes have effects that the endpoint name does not reveal.

**Adding `owner/*` can remove access.** Update Bundle Repositories ordinarily leaves alone any access that a read of the Bundle's repositories does not return. When the update adds `owner/*`, however, access is dropped for a repository in that GitHub organization that Claude's GitHub App no longer reaches.

**Deleting a credential is permanent but does not revoke the secret.**

```
DELETE /v1/organizations/claude_tag/bundles/{bundle_id}/credentials/{credential_id}
```

Delete Bundle Credential takes away the credential and the host access that came with it, and the step cannot be reversed. Claude Tag ceases to send the credential within about a minute. At the service that the secret belongs to, nothing is revoked by this call.

**Allowing a host can narrow the permitted methods.** A Bundle Domain that allows a named host covers `GET`, `HEAD` and `OPTIONS` alone by default. Other methods that were permitted only by the environment are stopped.

**Blocks can be overridden.** Bundles are attached to Slack channels or Slack workspaces, and one that is attached closer to the channel is able to override a block.